# Worked example: recovering from an archived subagent

A team runs a weekly report through a scheduled deployment, the Claude Managed Agents beta feature that starts agent sessions on a cron schedule. The agent, `agent_01ghi789`, references a subagent, and someone archives that subagent during a cleanup.

**The failure.** At the next trigger, the platform records a failed deployment run with `error.type: "agent_archived_error"` and pauses the deployment. The team finds the same value in the deployment's `paused_reason.error.type`, which mirrors the failed run. An archived environment or vault would have followed the same pattern, since unrecoverable session-creation errors produce a failed run and a pause.

**Step 1: repair the agent.** The team updates the agent to replace the archived subagent. Removing it would also work.

**Step 2: move the deployment.** The deployment still runs the older agent version, because it keeps its version when the agent changes. Sending the unchanged agent ID in `agent` moves it to the latest version. In the Python SDK:

```python
client.beta.deployments.update(deployment.id, agent="agent_01ghi789")
```

C# and Go callers use the field name `Agent`.

**An optional check.** Manual runs are permitted during a pause, so the team tests the fix without waiting a week:

```python
run = client.beta.deployments.run(deployment.id)
```

A session starts immediately, and the run is recorded with `trigger_context.type: "manual"`.

**Step 3: resume.**

```python
client.beta.deployments.unpause(deployment.id)
```

The same three steps, in the same order, also move a deployment off a retiring or retired model, with step 1 consisting of the model changes to the agent.